Priyanka manages laptops for a regional logistics company. She copied a small program that prints each team's spending onto a batch of machines, reopened Claude Desktop on third-party (3P), and saw nothing above the message box.

Two conditions apply to the status line, the one line of organization text that Claude Desktop shows above the message box in the Claude and Code tabs. First, it requires Claude Desktop 4.4212.0 or later, so devices on older versions need an update. Second, it is off by default: installing the program does nothing until the `sessionStatusLine` key is set. Priyanka checks the version on each laptop, then adds the key, with the program's full path, to the configuration source that holds her other keys:

```json
{ "sessionStatusLine": { "command": "/opt/example/bin/status-line" } }
```